A board game publisher wants traces for its small weekly batch of rule clarifications, but none for the huge one-off job that retags its entire card archive. The developer's idea is to switch the OpenTelemetry destination off while the big job runs, which would lose the other traces too.

The Claude API offers a control that applies to one batch. According to the December 10, 2026 release notes, the API emits `anthropic.messages.create` spans (trace records) for a Message Batch's requests when it processes them, and a large batch can send many. To turn these spans off for a batch, send its create request with a `traceparent` header whose sampled flag is off.

The publisher therefore adds that header to the request that creates the archive batch. The weekly batch is created without the flag turned off and keeps emitting spans, which include prompts and replies with Full content.